At a regional logistics company, Dana is an owner of the organization's Claude account. Staff have started building their own add-ons, and she wants to decide how freely those get shared with the whole company.

The control she needs is in admin settings on claude.ai. According to Anthropic's changelog entry on publishing skills and plugins to an organization's library, owners choose there how publishing works. The library is where a member's published skill or plugin becomes available for everyone in the organization to find and use. Dana picks one of three settings: Open, Requires review, or Off. If she wants a check before things reach colleagues, Requires review is the setting that sends requests to one queue. The choice belongs to owners, so the members who build skills and plugins publish under whichever setting Dana selects.